**Checking the ledger's income line for a missing location**

A ledger's income figure could leave out one of a business's locations, and gross card receipts from Square offer a way to catch that during a quarterly tax estimate. The check needs receipts from every location: `ListPayments` with no `location_id` yields payments for the main location alone. These receipts remain a cross-check and nothing more, since the profit and loss figures come from the ledger and Square's list is never to replace them. Claude gets this rule from tax-season-organizer, a skill in Anthropic's Small Business plugin.